Integrations, Anthropic's feature for connecting apps and tools to Claude, changes both what Claude knows and what it can do, according to Anthropic's May 1, 2025 announcement. Once tools are connected, Claude gains deep context about the user's work, including project histories, task statuses and organizational knowledge. Anthropic also says Claude can then take actions across every surface.